Every assay run leaves Oluwaseun with a plate-reader export that he reshapes by hand, scanning for replicates that look off. It takes him a while, and it happens after every single run.

This is a textbook case for a Claude skill, a set of written instructions Claude opens when a job matches it. Claude Academy's AI Fluency for Scientists (beta) course calls this example "run clean-up." The instructions tell Claude to turn the export into a table with the columns well, sample, replicate and value, flag any replicate that differs from the others by more than 20%, and add one summary row per sample. They also say to change no values and to list any rows that couldn't be placed.

Reshaping and flagging are slow for a person and quick for an AI, and Oluwaseun can spot-check the values against the original export.